Claude for Outlook supports a custom OpenTelemetry collector for Enterprise organizations. Such an organization can route the add-in's audit telemetry to a collector of its own, which allows integration with a SIEM (security information and event management system) or an observability platform. The capability depends on the plan: on Pro, Max, and Team plans, observability and audit export are not available.